Lars administers a plugin catalog for an engineering firm and habitually locks each listing to a fixed commit. Now he wants staff whose Claude Code is too old for a plugin's newest release to receive an earlier tagged one instead.

Claude Code v2.1.323 or later can offer an earlier compatible release, and the setup requires an unpinned source. For a `github`, `url`, `git-subdir`, or relative-path source, Lars omits `ref` and `sha` from the source in the marketplace entry.

A relative-path source such as `"./"` adds a step on the user's side. Staff must add the marketplace's git repository without a ref such as `#stable`, so Lars gives them the plain form:

```bash
claude plugin marketplace add your-org/your-marketplace
```